**Keeping pushed files from overwriting device storage**

To avoid having existing data overwritten, firmware that takes files from the Claude desktop app should refuse absolute paths and `..` before it writes anything. The check can be skipped only if nothing on the device's filesystem would be missed if overwritten. It is needed because the desktop passes along whatever filenames the dropped folder holds. In the Hardware Buddy folder push protocol the value to validate is `file.path`, the `path` in a message like this:

```
desktop:  {"cmd":"file","path":"manifest.json","size":412}
```